**Semgrep plugin: secure coding defaults**

Semgrep's plugin for Claude Code injects secure coding defaults, meaning guidance given to Claude on how to write code securely. The injection happens at two points: at session start, and again with each prompt. According to the plugin's listing in the claude.com marketplace, the aim is that Claude follows security best practices by default.